**Recording that a customer qualifies for EFS, then stopping**

Declaring an end customer eligible for Enterprise Frontier Safeguards (EFS) and creating their user profile happen in a single beta request from a platform on Amazon Bedrock. The request names the customer, cites the eligibility list by its `elst_` ID, and enables `platform-efs-attestation-2026-11-05`. No further onboarding step may follow before Anthropic's approval of the new profile. In the Anthropic Python SDK the method is `client.beta.user_profiles.create`:

```python
attestation = {
    "efs_edc_20261119": {
        "type": "list",
        "eligibility_list_id": "elst_011CZkZEw1jJdr7oATSiWoB2",
    },
}

profile = client.beta.user_profiles.create(
    name="Example Co",
    policy_attestations=attestation,
    betas=["platform-efs-attestation-2026-11-05"],
)
print(profile.id)
```